**Claude Desktop home**, a setting on the Config pages of Claude for Government, received a breaking change in release 2026.10.21.1. The change concerned cases where a setting enforced at a higher level conflicts with the choice made for **Claude Desktop home**. In such a conflict, members on Claude Desktop 1.52386.0 or later may lose Chat, Advanced file analysis or Cowork after a required relaunch.